# Worked example: tracking a migration with project-artifact

Suppose an engineer leads a software migration whose workstreams are a series of pull requests (PRs). She uses project-artifact, a Claude Code plugin from Anthropic's claude-plugins-official repository, to keep a status page for it.

**First session.** She types `/project-artifact`, although asking in plain words for a status page for the project would work as well. She points the plugin at the repo with its PRs and at the migration's design doc. A tracker would also be an accepted source. The plugin builds the page, publishes it and tells her the URL.

**What she sees.** The page is a single tabbed HTML file that is self-contained. It shows an overview with success criteria and the sequence of workstreams, and a "Next steps" strip is always visible. Tabs for background, plan, risks or FAQ are included only when they earn their place.

**What the PRs add.** Because her workstreams are pull requests, the page numbers them in sequence, making the dependency order obvious. She has the `gh` CLI installed, an optional requirement for PR-driven projects, and the plugin uses it to pull live PR, CI and review state.

**A later session.** Several PRs have moved forward, so she says "refresh the artifact". She does not need to list the sources or the address again, because the plugin remembers both. It re-gathers live state, redeploys to the same URL and replies with a short summary of what changed.